The investment-proposal skill in Anthropic's anthropics/financial-services repository begins each proposal with two one-page parts. "About Our Firm" gives the firm overview, history and AUM (assets under management), the investment philosophy in plain English, team bios relevant to this client, and the client service model, meaning how often they meet and whom the client calls. "Understanding Your Needs" restates the prospect's goals and concerns to show the advisor listened, names the key planning considerations identified in discovery, and describes what success looks like for them.